The Raw Data Pattern page is an example document for the Zoom Meeting SDK on Electron. It sits at `partner-built/zoom-plugin/skills/meeting-sdk/electron/examples/raw-data-pattern.md` inside the partner-built Zoom plugin, a Claude plugin for planning, building and debugging Zoom integrations, in the anthropics/knowledge-work-plugins GitHub repository. Its opening statement sets the tone for everything after it: "Raw data flows are advanced and require hardening." The page treats access to raw meeting data as an advanced technique, and it says such flows need to be hardened.